A `tool_result` block whose `status` is `"running"` turns an ordinary tool call on the Claude Messages API into an async call. The application puts this block in the `user` message right after Claude's call, without waiting for the work to finish, and the call stays open. A second `tool_result` block with the same `tool_use_id`, sent later, carries the outcome. The request also has to declare the wait tool in `tools`.

```json
{
  "type": "tool_result",
  "tool_use_id": "toolu_01",
  "content": "Started job 12. The tests are still running.",
  "status": "running"
}
```